Two Zoom jobs land on a freelance engineer's desk in the same week. One client wants a nightly background job that manages meetings with nobody at the keyboard. The other wants an app that its users interact with directly. He is unsure whether both should get access to Zoom the same way.

The Zoom plugin's `build-zoom-rest-api-app` skill, part of Anthropic's knowledge-work-plugins repository, pairs Zoom's OAuth flows with app types. Server-to-Server OAuth, abbreviated S2S, is for backend automation, which fits the nightly job. User OAuth with PKCE is for user-facing apps, which fits the second client.

Both flows are described in the skill's `concepts/authentication-flows.md`, which also covers the Device Code flow, and the skill points to `zoom-oauth` for full OAuth implementation. The plugin also offers the `/setup-zoom-oauth` workflow for choosing the auth model, scopes and redirect flow for a Zoom app.